**Auto mode in Claude Code: how its reach grew in late May 2026**

In Claude Code's auto mode, a classifier evaluates actions and can block them. Two releases, two days apart, widened where the mode could be used, and one of them also sharpened what the classifier looked for.

Version 2.1.154 (May 28, 2026) improved the classifier's detection of data exfiltration, and bulk transfers of repository contents were the case it singled out. In VS Code, the same release removed a prerequisite: auto mode no longer required the bypass-permissions setting in order to appear in the mode picker. A dismissable notice on the new-session screen explained auto mode the first time it was active.

Version 2.1.158 (May 30, 2026) brought auto mode to Bedrock, Vertex, and Foundry. Two conditions came with it. The models covered were Opus 4.7 and Opus 4.8, and the feature was opt-in through an environment variable:

```bash
export CLAUDE_CODE_ENABLE_AUTO_MODE=1
```

That release followed two other changes for the same three platforms in 2.1.154. Streaming tool execution, previously behind a feature flag, became always enabled, including on Bedrock, Vertex, and Foundry and when telemetry was disabled. The `←←` shortcut for opening the agents view also started working on those platforms and with telemetry disabled.

The changes differed in what they asked of the user. Streaming tool execution and `←←` came with the 2.1.154 upgrade alone. Auto mode on Bedrock, Vertex, or Foundry took version 2.1.158, one of the two named Opus models, and the variable set to `1`.